**Someone on my team deleted a Skill version last week. If I switch on audit logging today, can I see who did what?**

Only operations that happen while your organization's Compliance API is on get recorded. If it was off last week, that deletion wasn't logged, and the record can't be recovered by enabling it now.

Once the Compliance API is on, its Activity Feed captures the creation and deletion of Agent Skills and of Skill versions. Coverage includes changes made from the Claude Console, through a CLI sign-in, or with a Developer API key. Set up the Compliance API before you count on the Activity Feed as your audit trail for Skills.